Owners on Team and Enterprise accounts who want control over how thoroughly Claude reviews code now have three options to pick from. According to Anthropic's announcement in the Claude changelog, the options are named Quick, Standard and Deep, and they differ in depth, speed and cost. These three settings are the review levels of Claude's Code Review.